**"Choose Your Path": meeting, video and app skills**

"Choose Your Path" is a table in the `zoom-general` skill of the partner-built Zoom plugin that pairs a developer's goal with a skill. Five of its rows concern meetings, video and in-client apps:

| Goal | Skill |
|---|---|
| Embed Zoom meetings in an app | `zoom-meeting-sdk` |
| Custom web UI around a real Zoom meeting | `zoom-meeting-sdk-web-component-view` |
| Custom video experiences (Web, React Native, Flutter, Android, iOS, macOS, Unity, Linux) | `zoom-video-sdk` |
| Pre-built UI components for Video SDK | `zoom-ui-toolkit` |
| App that runs inside the Zoom client | `zoom-apps-sdk` |